On a whiteboard at a legal-operations startup, someone has drawn the contract review agent as one big box. A new hire asks where the NDA checklist files actually live, and whether the external services are inside that box too.

The Agent Skills architecture on Claude Platform separates three places. The agent configuration holds the core system prompt, the equipped Skills (for example `nda-review`, `docx` and `pdf`) and the equipped MCP servers. Those equipped MCP servers connect to remote MCP servers elsewhere on the internet. The third place is the agent's virtual machine, which provides Bash, Python and Node.js along with a file system.

A Skill is a directory of instructions and optional resources, and its contents live in that file system. The checklist would therefore be at a path like `skills/nda-review/SKILL.md` on the virtual machine, while the configuration only equips the Skill.